**Q: I assumed string values in a TypeScript union would be camelCase in anthropic-sdk-typescript, since it's a TypeScript project. Is that the convention?**

Not for hand-written string literal unions. The repository's REVIEW.md reports as Important a multi-word value in such a union that is not `snake_case`. Three kinds of value are excluded from the rule: `x-stainless-helper` tags, unions of method names, and names that an outside standard sets.

Another naming rule in the same list covers `AbortSignal`. A public `AbortSignal` parameter or option has to be named `signal`, and any other name is reported as Important.